Someone moving a `curl` script over to the Anthropic CLI (`ant`) might look for the place to add the `anthropic-beta` HTTP header for a Claude API call. For one family of commands no such step is needed, since the CLI chooses the right header and sets it automatically. That family is recognizable by name: the commands carrying the `beta:` prefix.